**Running a scheduled task on repository events, set up in the browser**

To have a Claude Code cloud scheduled task (formerly a routine, in research preview) start when something happens in a repository, you pick an event, adjust the repository if needed, and add filters if you want them. Nothing applies until you click **Save changes**, and the web UI prompts for the Claude GitHub App if the repository lacks it. These settings live in the **Edit scheduled task** dialog, opened at claude.ai/code/routines through **Edit** in the menu beside the task's name. There, the **+** in the **Trigger** row offers **GitHub event**.